**How to supply tokens to the Zoom Plugin's MCP connectors**

The Zoom Plugin for Claude, from Anthropic's knowledge-work-plugins repository, ships three connectors, which are Zoom MCP (Model Context Protocol) servers that give Claude live tool access: `zoom-mcp`, `zoom-docs-mcp`, and `zoom-whiteboard-mcp`. Their bundled definitions expect bearer tokens, the access credentials for the servers, in environment variables.

**Step 1. Export the tokens.** Each server has its own variable:

```bash
export ZOOM_MCP_ACCESS_TOKEN="your_zoom_user_oauth_access_token"
export ZOOM_DOCS_MCP_ACCESS_TOKEN="your_zoom_docs_mcp_access_token"
export ZOOM_WHITEBOARD_MCP_ACCESS_TOKEN="your_zoom_user_oauth_access_token"
```

The first line serves the main Zoom MCP server, the second serves the Zoom Docs MCP server, and the third serves the Whiteboard MCP server. The quoted values are placeholders. They indicate a Zoom user OAuth access token for the main and Whiteboard variables, and a Zoom Docs MCP access token for the Docs variable.

**Step 2. Check whether one token covers both the main and Docs servers.** Scopes are the permissions an OAuth token carries. When a single OAuth token includes the main Zoom MCP scopes and also the Zoom Docs MCP scopes, you may give `ZOOM_MCP_ACCESS_TOKEN` and `ZOOM_DOCS_MCP_ACCESS_TOKEN` the same value. The condition is that both sets of scopes are on that one token.

**Step 3. Restart.** Either restart Claude Code or re-enable the plugin, so that the MCP servers restart with the new environment. This step applies the first time you set a token and again whenever you rotate (replace) any of the three.